**Access to flagged messages in a Claude Console organization**

In a Claude Console organization, reading a flagged message's request and response through the Claude API takes an OAuth token whose user or service account has the Admin role. That token also needs a particular scope before it can call Get Review Item, the beta Compliance API endpoint at `GET /v1/compliance/review/items/{item_id}`. The scope is named `flagged_messages:read`.